A data engineer's report lists what each connected tool may be asked for during automatic sign-in from Claude. His loader turns blank strings into nulls, and now two opposite setups look identical.

The field he is loading is `allowed_scopes`, on the `mcp_server_managed_auth_updated` activity in the Compliance API (`GET /v1/compliance/activities`). It gives the OAuth scopes that enterprise managed authorization (auto-connect) may request for the MCP server after the change, as one space-delimited string. Null means no scope restriction is configured, or the server has no managed authorization settings. An empty string means a restriction exists and permits no scopes. His Python code must keep them apart:

```python
scopes = activity.get("allowed_scopes")
if scopes is None:
    label = "no restriction, or no settings"
elif scopes == "":
    label = "restriction permits no scopes"
else:
    label = scopes.split(" ")
```